To save space in long drafting sessions, a grant-writing assistant runs a helper that rewrites earlier messages before each request, cutting pasted budget tables down to one line. The conversation also carries `thinking` blocks, the reasoning that Claude produced in earlier assistant turns.

That helper is risky on models with preserved thinking. Changing an earlier turn on the client can invalidate the thinking blocks in every assistant turn that follows it. On those same models, context management performed by the server never invalidates thinking blocks.

The safer design sends earlier turns untouched and lets the Claude API do the trimming through context editing, which is in beta. With the Python SDK, pass `betas=["context-management-2025-06-27"]` to `client.beta.messages.create(...)` and list edits under `context_management`. The `clear_tool_uses_20250919` strategy removes old tool results, and `clear_thinking_20251015` manages old thinking. When both are used, `clear_thinking_20251015` must be listed first in `edits`.